The head of internal tools at a fintech company has engineers offering to build a friendly desktop app around their terminal agent so that finance and marketing can use it. He must decide whether to build, adopt something open-source, or buy.

Cyera faced the same choice, according to Anthropic's case study. Its team considered a wrapper around Claude Code, an app Cyera would maintain and push to laptops, and it surveyed open-source agentic AI projects. Everything required an engineer at the keyboard: the interfaces made sense to someone who already knew what a cron job was, and at the time little else was built for business users. Cyera chose Claude Cowork. "We knew we wanted a general-purpose agentic tool so that people could solve their own workflows," said VP of AI Steve Klementowski, and Cowork put that capability in an approachable interface.